**After my dream finishes I delete the output store or attach it to a new session. Same beta header for all of those requests?**

No, the header depends on what the request touches. In Claude Managed Agents, where dreams (memory-curation jobs) are in research preview, the mapping is:

| Call | Beta header |
| --- | --- |
| Dream endpoints | `dreaming-2026-04-21` |
| Session calls | `managed-agents-2026-04-01` |
| Memory store calls | `agent-memory-2026-07-22` |

Retrieving the dream needs `dreaming-2026-04-21`. Deleting its output store is a memory store call and uses `agent-memory-2026-07-22`. Creating the session that attaches the store uses `managed-agents-2026-04-01`. The SDK handles this selection itself, so these Python calls each go out with the correct header:

```python
dream = client.beta.dreams.retrieve(dream.id)
session = client.beta.sessions.create(
    agent=agent_id,
    environment_id=environment_id,
    resources=[{"type": "memory_store", "memory_store_id": output_store_id}],
)
```